Mei's data team has used its own plugin in Claude Code for weeks without trouble. The plugin keeps helper scripts in a `bin/` folder at its top level. Now her manager wants analysts to have it in claude.ai chat and Cowork on the company's Team plan, and Mei assumes the repository can be added as it is.

Working in Claude Code does not guarantee that. Organization sync, which reads a marketplace repository for organization settings on claude.ai, applies tighter rules than Claude Code to the repository's visibility and to the plugin source types it will accept. It also rejects any plugin that has a top-level `bin/` directory, so Mei's would be refused in its current layout. On Team and Enterprise plans, she should compare the repository with the plugin sources that organization sync accepts before it is added in organization settings.